Two engineers at a veterinary clinic's appointment-reminder service argue over a small helper that lowercases every header name before it reaches the Claude API client. One of them wrote it long ago so that `X-Clinic-Id` and `x-clinic-id`, set in different parts of the code, would count as one header. The other asks whether it still earns its place now that the project runs the `anthropic` Python SDK 1.x.

On 1.x the SDK ignores casing itself. It merges four header sources case-insensitively: `default_headers`, `extra_headers`, `with_options(default_headers=...)` and `ANTHROPIC_CUSTOM_HEADERS`. When two entries share a name in any casing, the later entry replaces the earlier one. The rule also covers headers that the SDK sets itself, so a custom entry with the same name as one of those replaces it even when the capitalization differs.